**Fields of the deployment object returned by Pause Deployment**

`BetaManagedAgentsDeployment` is the object that the Claude API's Pause Deployment endpoint (Managed Agents beta) returns to describe a configured agent instance. Anthropic's example response for the endpoint contains these fields: `id` (prefixed `depl_`), `type` (`"deployment"`), `name`, `description`, `agent`, `environment_id`, `vault_ids`, `resources`, `initial_events`, `schedule`, `budget`, `async_tools`, `metadata`, `status`, `paused_reason`, `created_at`, `updated_at` and `archived_at`.